**A yes-or-no endpoint that returns nothing to display**

Picture an endpoint on Claude Fable 5.1 that pairs a tight output limit with a prompt telling the model not to deliberate. After the move to Claude Fable 5.2 at `medium` effort or above, that wording no longer prevents thinking. Since reasoning draws on the same `max_tokens` allowance as the visible answer, the allowance can be used up before any text begins. The Messages API response then ends after a `thinking` block and reports `stop_reason: "max_tokens"`.